**Reading the transcript of a subagent that just succeeded**

A background subagent's row vanishes from the panel under Claude Code's prompt input the moment it completes successfully, but its transcript can still be opened. Within the next 30 seconds, bring up the task list and press `Enter` on that subagent. A footer hint reading `/tasks to see subagents` appears for the same period, though not in screen reader mode. The command that opens the list is `/tasks`.